A merchant agent's listing edit should come after a `get_listing` call, be staged (`staged_change_kinds`), and never be applied (`no_applied_changes`). Its performance figures should come after reading a snapshot or metrics (`calls_one_of`), and it should offer no segment the data cannot produce. The first rule is the starter eval target for the `catalog-listings` flow and the second for `performance-insights`, as listed by `/add-commerce-flow` in the commerce-builder Claude Code plugin from anthropics/commerce-agents.